Half of a garden center's plant-care advisor lives in Azure Kubernetes Service (AKS) pods with Entra Workload Identity; the other half is an App Service app with a managed identity. Both sit in one Microsoft Entra tenant and both call the Claude API through Workload Identity Federation. The developer needs one lifetime limit that works for the two.

The limit is `max_jwt_lifetime_seconds` on the federation issuer, Anthropic's record of the tenant, and the right value is `86400`. AKS `client_credentials` tokens default to 60 to 90 minutes, which the Console wizard's `7500` handles, but managed identity tokens carry up to 24 hours between `iat` and `exp`. Setting `86400` on the **Issuers** tab of the Claude Console's Workload identity page covers both paths.

There is a cost: when a longer lifetime is accepted, a leaked Entra token remains exchangeable for longer.